`reddit-ads`, described as "Reddit Ads with Opus Growth", is one of six components in the Social Ads by OG plugin listed in the Claude marketplace. It covers Reddit ad accounts, campaigns, ad groups and ads with their status and rejection reasons. Its listing adds performance reports and change history, pausing, budgets and edits, and posts.